In Claude Managed Agents (beta), the directory `/mnt/session/outputs/` is the exit point of a session's sandbox, the environment where the agent reads and writes files. Whatever the agent saves there becomes available through the Files API, scoped to that session. A developer finds those files by filtering on `scope_id`, which requires the `managed-agents-2026-04-01` beta header. With the Python SDK:

```python
files = client.beta.files.list(
    scope_id="sesn_abc123",
    betas=["managed-agents-2026-04-01"],
)
for file in files:
    print(file.id, file.filename)
```

A file shows up in the list shortly after the agent finishes writing it, sometimes a few seconds after the session goes idle.